**Q: Our Managed Agents setup uses `claude-mythos-5-1`, and we're moving to Claude Platform on AWS. Can we still use async tools?**

Check your model first, because Claude Platform on AWS doesn't list the Claude Mythos models for async tools in Claude Managed Agents. The Claude API and Claude Models on Google Cloud (Anthropic managed) do list them.

Async tools let the agent keep working while tool calls run, and they're in beta on these models:

- `claude-fable-5-2`, `claude-fable-5-1`, `claude-fable-5`
- `claude-mythos-5-2`, `claude-mythos-5-1`, `claude-mythos-5`
- `claude-opus-5-6`, `claude-opus-5-5`, `claude-opus-5`, `claude-opus-4-8`
- `claude-sonnet-5-6`, `claude-sonnet-5-5`, `claude-sonnet-5`
- `claude-haiku-5-5`

On AWS, pick one of the Fable, Opus, Sonnet or Haiku models above. The beta header `managed-agents-2026-04-01` is required.